"Zero Trust for AI agents," Anthropic's guide to securing agent deployments, divides its parts between two audiences. Parts I and II give CISOs (chief information security officers) and other security leaders the threat landscape and compliance context they need. Parts III, IV, and V are implementation guidance, intended for the architects and engineers who work with those leaders.